**Our internal proxy only knows how to attach a Bearer header. Is that enough for the Claude Admin API, or does some credential insist on `x-api-key`?**

Bearer is enough. All three credentials that the Admin API accepts can travel in `authorization: Bearer`, and none of them requires `x-api-key`.

| Credential | `authorization: Bearer` | `x-api-key` |
| --- | --- | --- |
| Access token with the `org:admin` scope | Yes | No |
| Console Admin API key (`sk-ant-admin...`) | Yes | Yes |
| Personal or service account key scoped to the organization | Yes | Yes |

The constraint runs in the other direction: the two kinds of key have a choice of header, while the access token belongs in `authorization: Bearer`.